# Case Study: Building a Claude Design System from Brand Files

Tomás runs marketing for a small studio on a Pro plan. The decks he gets from Claude are good, yet they don't look like the studio's. The cause is simple: Claude has never seen the brand, so it relies on its own defaults. A design system, a beta feature on Pro, Max, Ultra, Team and Enterprise plans, supplies the missing colors and type.

He creates one and lands on an empty page that asks "Not sure where to start?" Cards offer Sync from GitHub, Build from connectors and Upload brand files. The studio's brand exists as files, so he takes the third. Picking one of the other two cards would start Claude in the adjacent conversation. This one has him add files first and then choose **Create design system**.

Logos, fonts, a guidelines PDF, a token file, and finished slides or screens are all suitable. Tomás was going to upload only the guidelines PDF, but he adds the logo, the fonts and two finished client decks. Files showing the brand in use give Claude more to work from than guidelines alone.

Claude reads the files and writes a first draft. It is short, which is deliberate, and Claude asks whether it is enough or should be taken further. Tomás asks for more. His files happen to show no corner radius, and Claude is designed to ask in that situation before it fills in a value, so he can supply the number himself.